Choosing client-side direct execution, the variant of programmatic tool calling in which your application runs Claude's tool-calling code locally, rests on three conditions holding together. Your application can safely run arbitrary code. You want the smallest implementation. And Anthropic's managed offering on the Claude API doesn't fit your needs. The first condition matters because this approach executes untrusted code outside a sandbox and its tool calls can be vectors for code injection.